**Giving different teams different models and policies in Claude Code**

When one team should have certain models and policy and another team different ones, identity provider (IdP) groups are the unit of control in the Claude apps gateway. Enforcement happens in two places. The server decides which models a group may call. The Claude Code CLI is the component that applies a group's policy, which it receives from the gateway and places at the managed settings tier. Both halves make up the gateway's model access and managed settings by IdP group.